Before letting her team use an automated tool for company summary slides, a vice president in an M&A group wants to know what happens between the request and the finished file. The `/one-pager` command, part of the Investment Banking plugin in Anthropic's anthropics/financial-services repository on GitHub, lays out a five-step workflow for building a one-page company strip profile.

Step 1 gathers company information, starting with the company name or ticker. Step 2 checks for available PPT template skills, so that a branded template can be used. Step 3 loads the `strip-profile` skill, which handles clarifying requirements, researching the company and creating the slide. Step 4 is a visual review of the finished slide, including a preview shown to the user for approval. Step 5 delivers the output: the PowerPoint file, an image preview and a summary of key data points.